A freelance campaign planner named Wen has two briefs due this week. One is for accounting software sold to companies, and the other is for running shoes sold to individual shoppers. She would like to describe each target group in ordinary sentences and see what exists.

According to its Claude marketplace listing, Dun & Bradstreet's D&B Digital Audiences plugin supports this way of working. Users write in natural language in Claude to discover relevant business and consumer audiences, so both of Wen's briefs fall within what the listing describes. The listing names two further uses: exploring targeting opportunities and accelerating campaign planning. It attributes the audience intelligence behind the plugin to two names, Dun & Bradstreet and Eyeota, and it identifies Eyeota as a Dun & Bradstreet Company.